**How does the Dragonboat plugin for Claude tie requests and portfolio items together?**

Four tools in the Dragonboat plugin handle these connections, three named for linking and one for promoting:

```
link_portfolio_item_to_integration
link_portfolio_item_to_request
link_request_to_portfolio_item
promote_request_to_portfolio_item
```

Linking between a portfolio item and a request appears in both directions, as `link_portfolio_item_to_request` and `link_request_to_portfolio_item`. A third link tool, `link_portfolio_item_to_integration`, is named for connecting a portfolio item to an integration. The fourth, `promote_request_to_portfolio_item`, is named for promoting a request to a portfolio item, and it is the only promote tool in the plugin's Claude marketplace listing.